**Q: I'm writing custom tools with the Claude Agent SDK in both TypeScript and Python. Where do I attach hints about how a tool behaves, such as "this one only reads"?**

Use tool annotations, which are optional metadata describing a custom tool's behavior. Every hint field is a Boolean. In TypeScript, they are the fifth argument to the `tool()` helper:

```typescript
import { tool } from "@anthropic-ai/claude-agent-sdk";
import { z } from "zod";

tool(
  "get_temperature",
  "Get the current temperature at a location",
  { latitude: z.number(), longitude: z.number() },
  async (args) => ({ content: [{ type: "text", text: `...` }] }),
  { annotations: { readOnlyHint: true } }
);
```

In Python, import `ToolAnnotations` from `claude_agent_sdk` and pass it through the `annotations` keyword argument of the `@tool` decorator:

```python
from claude_agent_sdk import tool, ToolAnnotations

@tool(
    "get_temperature",
    "Get the current temperature at a location",
    {"latitude": float, "longitude": float},
    annotations=ToolAnnotations(readOnlyHint=True),
)
async def get_temperature(args):
    return {"content": [{"type": "text", "text": "..."}]}
```

Annotations describe the handler without restricting it, so keep them accurate.